Flaky networking in a data center cut off a locksmith-dispatch assistant mid-request, seconds after a locksmith chain approved the app. The server had sent the approval code and never heard back. The developer fears that sending it twice could break something.

It won't. In Linked billing (Claude Platform OAuth, beta), the code exchange posts the customer's authorization code to `auth.claude.com` in return for a connection ID and OAuth tokens. A code works once, yet a retry after a timeout is safe, and its result reveals what happened:

- **The first try never arrived:** the retry succeeds, provided it comes within the code's 5 minutes.
- **The first try got through:** the retry returns `invalid_grant` and changes nothing.

So the server sends the same code once more, promptly. If `invalid_grant` comes back, the next step is to check whether the chain is linked.